Priya, a backend developer, has three wishes for Claude Code: keep a tally of tool calls, show it on the spinner, and refuse one command outright. A mod covers all three. A mod is a plugin of JavaScript or TypeScript event handlers called hooks, and when an event fires, a hook has three choices. It can observe, noting what's happening and letting the event continue unchanged. It can rewrite, changing the event before it continues. It can answer, handling the event itself so the usual behavior doesn't run, which is how refusing a command works.

Below, the `tool.call` hook observes and the `ui.render` hook rewrites the spinner:

```javascript
let calls = 0

export function register(on) {
  on('tool.call', async ($, e, next) => {
    calls += 1
    $.ui.invalidate('ui.render')
    return next(e)
  })

  on('ui.render', { component: 'Spinner' }, async ($, e, next) => {
    return next({ ...e, props: { ...e.props, suffix: ' · tool calls: ' + calls + '…' } })
  })
}
```